"Allow local MCP servers" is a setting that affects Claude Code in organizations managed in Anthropic's Enterprise Admin Console. Since Claude Code 2.1.335, when the setting is off, Claude Code stops local MCP servers. There is one exception: servers that an admin's allowlist names are not stopped.